# Questions about configuration and Claude Desktop's EDR install events

Claude Desktop reports each install of an endpoint detection and response (EDR) sensor in Claude's virtual machine (VM) to your OpenTelemetry collector. These answers connect configuration to what you see there.

**Which keys matter, and were they renamed?**
`workspaceVmEdrPackagePath` was `coworkEDRIntegration` before Claude Desktop 19.28495.0, and `workspaceVmEdrVendorId`, where you name your vendor, was `coworkEDRIntegrationVendor` before that same version.

**Will an unset package key show up as a failure?**
No. If `workspaceVmEdrPackagePath` isn't set, or its name is misspelled in the managed configuration, Claude Desktop sends no record at all. The same is true when the VM fails to start.

**What do settings and path problems look like when a record does arrive?**
They appear in `lam_vm_edr_extension_install_failed` with `edr_outcome_kind` set to `refused_host`. Claude Desktop, or its Windows VM service, declined before the script could run. Common reasons include `not_machine_managed`, `config_invalid`, `vendor_not_named`, `path_unresolvable`, `path_unreadable`, `path_bad_size` and `flag_state_unknown`. Check device management settings and the package's location.

**What does `switched_off` with `vendor_blocked` mean?**
Anthropic switched the integration off. In that record, `edr_vendor_id` contains the vendor from your `workspaceVmEdrVendorId` setting.

**Does Anthropic's switch apply to a fully third-party deployment?**
It doesn't exist there. For the same deployment type, `flag_state_unknown` doesn't occur either. Elsewhere, that reason means the app couldn't recently check Anthropic's switch.